A live pair-programming plugin uses Claude Fable 5.2 through Claude in Microsoft Foundry, and its users find the wait for replies too long. The developer wants a quicker option without leaving the model.

Fast mode is the feature to try. For Claude Fable 5.2 it is available in Messages API requests on these platforms:

- the Claude API
- Claude Models on Google Cloud (Anthropic managed)
- Claude Models on Google Cloud (Google managed)
- Claude in Microsoft Foundry

Foundry has two particulars. Fast mode there is offered for deployments hosted on Anthropic, and it has its own model ID, `claude-fable-5-2-fast`. The developer should confirm how the deployment is hosted, then use that ID.

Claude Mythos 5.2 also has fast mode in Messages API requests. Its platform availability is listed separately, so check it for that model.